**Two limits on `read_console` and `read_network`**

`read_console` and `read_network`, members of Claude's browser use tool (`browser_toolset_20260801`), return a tab's console entries and network entries. Both rely on your own browser automation, which sets two boundaries. They can report only the activity that the automation is able to capture, and their record starts at the moment the automation attached to the tab. Anything earlier is unavailable to them.